**Q: I'm putting together a short history of the Model Context Protocol for my team. Who was in charge when formal governance was introduced?**

Justin Spahr-Summers and David Soria Parra were. SEP-932, the Specification Enhancement Proposal created on 2025-07-08 that established governance for the Model Context Protocol (MCP) project, named the two of them as Lead Maintainers. That was the top role in the hierarchy, with the power to veto any decision, to appoint and remove Core Maintainers, and to hold admin access to all infrastructure. David Soria Parra was also the proposal's author.

Date the claim in your write-up. SEP-932 has Final status and is kept as a historical record, so it shows who held the role as accepted and does not reflect later changes.